**`pip` and `curl` in my tasks seem to skip the proxy, and I've been searching `main.log` for the reason. Am I in the wrong file?**

Yes. Those commands run in the sandboxed shell, the isolated environment where Claude Desktop on 3P (third-party inference) executes a task's commands. Look in `cowork_vm_node.log`, in the same logs directory as `main.log`, for these lines:

* `[VM:start] guest egress pinned to fixed proxy at …` (or `PAC script at …`): a managed configuration key pinned the proxy when the sandbox started.
* `[VM:start] PAC fetch from … failed (…); guest connects directly`: the sandbox's copy of the PAC (proxy auto-configuration) script was not downloaded, so the sandbox connects directly.

On Linux, the sandboxed shell's commands connect directly.